# Troubleshooting: Reflect or the monthly recap doesn't appear in Claude

**Symptom:** You look for Claude's monthly recap, the Reflect page that summarizes how you have been using Claude, and you can't find it.

**Check the plan.** Free, Pro, Max and Ultra plans have the recap. Team and Enterprise plans do not.

**Check where you are looking.** On the web and in Claude Desktop, the updated Settings layout places the recap inside **Settings > Wellbeing**; select "View" under **Reflect**. In the older layout the page is **Settings > Reflect**.

**Check the mobile app.** On iOS and Android, update Claude to the newest app version. An iPhone or iPad must also run iOS 26 or later for now.

**Check memory.** The recap appears only while memory is on. No separate recap toggle exists to search for. The setting that governs it is **Generate memory from chats**, found in **Settings > Your Claude**, or in Settings > Memory in the older layout. With that setting on, an eligible account has the recap by default, and with it off the recap is disabled.

**Don't wait for it to arrive.** Having memory on does not make Claude prepare a recap in the background. The recap is generated only when you open the page, and a person who never opens it has none created.

**If every check passes.** The feature is rolling out gradually and hasn't reached every account. A friend on the same plan may therefore see Reflect while you don't, and the remedy is to check back later.